Polling a plugin version in the hope of prompting a fresh scan achieves nothing: reads in the Claude Plugins API never trigger scanning, and the API lacks a rescan request. Unchanged files can be scanned again in two ways. For an organization-owned plugin in a `manual` marketplace, store them once more as a new version, which is scanned separately. Otherwise use the retry in claude.ai if it is there, knowing that it covers just the waiting version (or the served one when nothing is waiting) and not, say, a pipeline's new build. Support is the remaining path for getting a new content scan.